A sales director forwards an angry customer's letter to the legal department and asks, an hour later, whether a reply has gone out. The in-house lawyer has so far only had the letter analyzed and a response approach recommended.

No reply has been sent, and none would be at this stage. The lawyer ran `demand-received`, the skill in the litigation-legal plugin of Anthropic's claude-for-legal repository that triages inbound demand letters. Sending a response is listed among the things this skill does not do: it stops at the triage decision. That triage includes extracting the letter's fields, cross-checking the portfolio, assessing merit and presenting response options with a recommendation.

Response drafts are written in a different skill, `demand-draft`. The lawyer can tell the sales director that the triage is done and that drafting a reply is a separate step.